**Q: Could someone show real JSON for an MCP elicitation field with checkboxes over plain strings, with one option as the default?**

This is the untitled multi-select shape from SEP-1330, a Final MCP proposal created 2025-08-11:

```json
{
  "type": "array",
  "title": "Color Selection",
  "minItems": 1,
  "maxItems": 3,
  "items": {
    "type": "string",
    "enum": ["Red", "Green", "Blue"]
  },
  "default": ["Green"]
}
```

The outer `type` is `"array"`, and the allowed values sit in `items.enum`. The user chooses between one and three colors, as set by `minItems` and `maxItems`. Note that `default` is an array, even with a single entry. Since SEP-1330 is a historical record, check the current MCP specification for changes made after it was finalized.